**Tunnel OAuth configuration** and split metadata are the two ways to make OAuth sign-in work through an MCP tunnel in Claude Enterprise, and each begins only after the authorization server has a tunnel route. With the first, an Owner enters five values on the connector: Issuer, Authorization endpoint, Token endpoint, an optional Registration endpoint, and Requested scopes. With the second, you edit two metadata documents, one on the authorization server and one on the MCP server. After those edits, clients on your own network, such as Claude Code on a member's computer, can't sign in.